A platform lead at a furniture retailer learns that engineers now run three Claude Code instances each. He wonders how the team's rules can hold across that much activity, and how anyone would later tell who was responsible for a given change.

Anthropic's AI-native SDLC playbook, dated August 21, 2026, addresses this under governance for parallel sessions, which are separate Claude Code instances each working in its own git worktree. More sessions mean more output, it says, so the controls have to come from configuration in the repo. Hooks and permission settings kept there apply to all sessions. A hook is a deterministic control that runs on each matching action, for example blocking an edit to a protected path.

On responsibility, the playbook states that what a session does is logged and attributed to the engineer who ran it.